**Q: People publish their own legal skills for Claude. How do I find those, and does anything check them before they're installed?**

The Legal Builder Hub plugin for Claude does both. It finds, reviews, installs, and updates community-built legal skills from registries like Lawvable. Skills are reusable, encoded workflows that teach Claude how to complete specific legal tasks in a repeatable way. According to Anthropic, every install through Legal Builder Hub comes with three checks: a security review, a license gate, and a freshness check. Anthropic calls the plugin "the trust layer for the open legal skills ecosystem."